`client.beta().sessions().events().send(session.id(), ...)` delivers both user messages and tool confirmations to a Claude Managed Agents session from the Anthropic Java SDK. A tool confirmation is the allow-or-deny answer to a paused tool call. Either kind of event is attached with `EventSendParams.builder().addEvent(...)`, and `send` may be called while the session's event stream is open.

```java
client.beta().sessions().events().send(session.id(), EventSendParams.builder()
    .addEvent(BetaManagedAgentsUserMessageEventParams.builder()
        .addTextContent("Summarize the repo README")
        .build())
    .build());

client.beta().sessions().events().send(session.id(), EventSendParams.builder()
    .addEvent(BetaManagedAgentsUserToolConfirmationEventParams.builder()
        .toolUseId(toolUseId)
        .result(BetaManagedAgentsUserToolConfirmationEventParams.Result.ALLOW)
        .build())
    .build());
```